**Earlier reasoning still visible in the outgoing request**

You inspect a retry headed for a fallback model and find thinking blocks from turns one through three, none of which involved a handover. That is expected. Turns without a `fallback` block keep their thinking blocks as they leave the client, and the Claude API decides what happens next by dropping any that the fallback model can't read. The component forwarding them untouched is the SDKs' client-side refusal fallback middleware, a beta feature available in Python, TypeScript, C#, Go, Java, PHP, and Ruby.